Two developers on a tenant-maintenance ticketing app each made a small edit, and together they spent a week wondering why Claude Haiku 4.5 (`claude-haiku-4-5-20251001`) sometimes answered without reasoning first. One rebuilt assistant messages during the tool loop, copying only the tool call. The other ended requests with the opening words of Claude's reply to fix the format.

Their app uses extended thinking on the Claude API, a deprecated setting that sets a fixed thinking budget with `budget_tokens`. Each edit turns it off silently. Dropping the thinking block in a tool loop leaves the turn in progress without one at its start. Ending the request with a prefill, meaning reply text written in advance, has the same result. In both cases the API serves the request with thinking off and raises no error. The team should send the assistant turn back whole, beginning with its thinking block, and remove the prefill.